Jonas, a procurement manager, learns from his morning briefing that Lisa is waiting for his answer on a vendor contract. Writing back normally means rereading the whole thread and checking his task list so he doesn't promise something that is still blocked.

Because he got the briefing in Cowork, the workspace in Claude that connects to tools such as Slack and Notion, he can ask Claude to draft the reply. Cowork writes it using what it knows about the topic: the thread history, related tasks and his current priorities.

He continues the conversation, naming the thread and the points he wants to make:

```
Draft a response to Lisa's vendor contract thread. I want to confirm we're moving forward but need to flag the budget dependency.
```